A connector in Claude Cowork links Claude to a work app such as Slack or email, and once it is on, the user refers to it naturally in a prompt. Two examples are "Check what the team said in Slack about the launch" and "find the customer follow-up email from last quarter". Claude knows where to look from an everyday request like these.